**Which threading mechanism a Linux Zoom GUI app uses**

Threading in a Linux desktop app on the Zoom SDK depends on which GUI toolkit the app is built with. When it relies on the Glib main loop together with idle callbacks, the toolkit is GTK. When it relies on signals/slots together with QMetaObject, the toolkit is Qt. Both mechanisms are named in the threading row of the Qt vs GTK table in "SDK Wrappers and GUI Integration", a guide in the partner-built Zoom plugin within Anthropic's knowledge-work-plugins repository.